**Why a reference is refused when a credential is saved**

Anthropic rejects a credential at save time if it uses a reference like `file:<path>`, or puts a reference in an unsupported field. The supported places are the bearer header value, the basic password, the AWS SigV4 secret access key, the private key for OAuth 2.0 JWT bearer, the client secret or private key for OAuth 2.0 client credentials, and a Google Cloud service account key with its additional header values. In those fields the accepted form is `secret:<id>`, the secret reference to a value held by Claude Code's self-hosted Agent Proxy.